**Q: We discuss the review crew's findings by label, like "B2". Will those labels shift around when I push again, or if I rewrite the branch?**

On a normal push they hold. The claude-quickstarts pull request review crew keeps earlier findings' names, proven or not, and numbers new findings on from the last, so B2 stays B2 and the next one is B3. Its bug hunting agent is told what is already filed, so it looks for new bugs. After a merge into the branch the names are also kept. A force push is conditional: the names stay when an earlier commit that the crew marked is still in the pull request. If the force push rewrites every marked commit, the names are lost and the crew starts over.